# How to give a Python Claude Agent SDK agent a code review skill

A skill is a markdown file that provides an agent with specialized knowledge or a workflow it can invoke. It suits a review checklist because it loads on demand: at startup the agent receives only skill descriptions, and the full text arrives when it is relevant. `CLAUDE.md`, by comparison, loads in every session.

**1. Create the file.** Save the checklist as `.claude/skills/<name>/SKILL.md`, with your skill's name in place of `<name>`. This step cannot be done through an SDK call, because the SDK has no API for registering skills in code.

**2. Let the SDK discover it.** Skills are found on the filesystem through `setting_sources`. Including `"project"` picks up whatever is in `.claude/skills/` automatically, and `"user"` adds your user-level skills.

**3. Run the query.**

```python
from claude_agent_sdk import query, ClaudeAgentOptions, ResultMessage
import asyncio


async def main():
    async for message in query(
        prompt="Review this PR using our code review checklist",
        options=ClaudeAgentOptions(
            setting_sources=["user", "project"],
            skills="all",
            allowed_tools=["Read", "Grep", "Glob"],
        ),
    ):
        if isinstance(message, ResultMessage) and message.subtype == "success":
            print(message.result)


asyncio.run(main())
```

Here `skills="all"` enables all of the user and project skills explicitly. Had you left the `skills` option out, the discovered user and project skills would still be enabled and the Skill tool would be available, which matches how the Claude Code CLI behaves.

The TypeScript SDK expresses the same configuration with camelCase names: `options: { settingSources: ["user", "project"], skills: "all", allowedTools: ["Read", "Grep", "Glob"] }`.